Which install goes, and when may it return? On a Claude Enterprise MCP tunnel whose two certificate authority (CA) slots are each used by a cluster or first host, the earlier expiry decides: that install is removed, after its added hosts. Its return depends on the other CA. With no replacement needed there, add the install back and you're finished. Otherwise it comes back only after the final step of the replacement, because its new CA would occupy the slot the replacement depends on. Either way, add it without reusing a revoked CA. That is how removing one install makes room.